**Q: My Python agent's sessions live on local disk. Can the Claude Agent SDK keep them in a backend I control? I thought only TypeScript could.**

The Python SDK caught up in version 0.1.64, when the Claude Agent SDK for Python added full `SessionStore` support at parity with the TypeScript SDK. `SessionStore` is a protocol, meaning an interface that a storage adapter implements. It shipped with 5 methods: `append`, `load`, `list_sessions`, `delete` and `list_subkeys`.

Version 0.1.64 also included `InMemorySessionStore` as a reference implementation of the protocol. Transcript mirroring arrived via `--session-mirror`, and the release added session resume from a store, so a session held in your adapter could be picked up again.